When an item will run out and how much of it to reorder are separate questions, and each gets its own sales rate. For the stockout date and days of cover, Claude is told to take whichever is higher of the 7-day and 28-day daily rates, a number named `stockout_velocity`. For the reorder quantity it takes the 28-day rate alone, named `sizing_velocity`. Anthropic's small-business plugin defines both in its inventory-planner skill, which treats them as two different numbers to be kept apart.